Strict tool use, which makes Claude's tool inputs follow a JSON Schema through `strict: true`, has stable status on these platforms:

* Claude API
* Amazon Bedrock
* Amazon Bedrock (bedrock-runtime)
* Claude Platform on AWS
* Claude Models on Google Cloud (Anthropic managed)
* Claude Models on Google Cloud (Google managed)
* Microsoft Foundry